A student in a web development course has just installed a code intelligence plugin in Claude Code and is searching for a command to switch it on before starting her homework, a set of `.js` and `.ts` exercises. The TypeScript LSP plugin needs no such step. Once installed, it activates automatically when she works with TypeScript or JavaScript files. Its language server, the program that analyzes the code, runs in the background and provides real-time code analysis while she works. She can go straight to her exercises and ask Claude something like "check for type errors in this file" without first launching the server by hand.